# The result of a request in a Message Batch

In the Claude API, a Message Batch bundles Message creation requests, and the processing result for one of those requests is represented by a type called `MessageBatchResult`. It is defined as one of four alternatives:

```
MessageBatchResult = MessageBatchSucceededResult or MessageBatchErroredResult or MessageBatchCanceledResult or MessageBatchExpiredResult
```

Any given result is therefore a `MessageBatchSucceededResult`, a `MessageBatchErroredResult`, a `MessageBatchCanceledResult` or a `MessageBatchExpiredResult`.

What a result contains depends on what happened to its request, and there are three cases. If processing was successful, the result holds a Message output. If processing failed, it holds an error response. If processing was never attempted, it holds the reason, such as cancellation or expiration. The second and third cases differ in an important way: an error response describes processing that failed, whereas a cancellation or expiration reason describes a request that was not processed at all.

Results for a batch are obtained from the Retrieve Message Batch results endpoint, where `{message_batch_id}` identifies the batch:

```
GET /v1/messages/batches/{message_batch_id}/results
```

The endpoint streams the batch's results, and the format of what it streams is a `.jsonl` file. A program that processes the outcome of batched requests has four result types to account for, and a Message output is what it finds in the successful case. For the others, it finds an error response or the reason processing was not attempted.